**Memo to the product lead: what our linked billing launch depends on**

You asked what could block our rollout of linked billing, the Claude Platform OAuth feature that connects a customer's Claude organization to one of our app's user profiles so that we can bill through it. Four items need attention.

**Status.** Claude Platform OAuth is a Beta Service, meaning prerelease software. Anthropic provides it under the Service Specific Terms and our agreement with them, such as the Commercial Terms of Service. Endpoints, parameters and behavior can change while the beta runs, and it might not be suitable for production use. The launch decision has to accept that risk.

**Header.** On the Claude API the feature is in beta. The beta header `user-profiles-billing-2026-10-01` goes on requests that send `billing_policy`, and our other calls don't need it.

**Models.** Whatever we ship must use a supported model:

- Fable: `claude-fable-5-2`, `claude-fable-5-1`, `claude-fable-5`
- Mythos: `claude-mythos-5-2`, `claude-mythos-5-1`, `claude-mythos-5`, `claude-mythos-preview`
- Opus: `claude-opus-5-6`, `claude-opus-5-5`, `claude-opus-5`, `claude-opus-4-8`, `claude-opus-4-7`, `claude-opus-4-6`, `claude-opus-4-5-20251101`
- Sonnet: `claude-sonnet-5-6`, `claude-sonnet-5-5`, `claude-sonnet-5`, `claude-sonnet-4-6`
- Haiku: `claude-haiku-5-5`, `claude-haiku-4-5-20251001`

**App settings.** Two settings under our own control produce `access_denied`, and we should check them before looking at the customer's side. If **Who can link** reads "only" after our organization's name, nobody can link; the fix is to open the app's **Settings** tab, select **Any Claude user** and click **Save changes**. While the app isn't live, anyone missing from its **Test users** list gets the same error on clicking back to us, so we either add each pilot participant as a test user or publish the app.